**Q: Claude is off by default in our Slack. One channel just got approved. How do I enable it there only?**

Go to `claude.ai/admin-settings/claude-tag`, the admin page for Claude Tag, the Claude app that works in Slack. Open the **Channels** tab under **Claude's access**, open the approved channel's page, and turn on the **Enable Claude Tag in this channel** switch. If the channel isn't listed on the **Channels** tab, set it up first. Turning Claude on or off for an individual channel is an Enterprise plan setting, and only an Owner of your Claude organization or a Claude Tag admin can change the switch. At a healthcare organization, enable only channels approved as free of protected health information.